"Product Storage and Stability" is Section 6.2.3 of the NIH-FDA clinical trial protocol template, an asset of the clinical-trial-protocol skill in Anthropic's anthropics/healthcare repository. It asks for the storage and stability requirements of the study intervention and the control product, giving protection from light, temperature and humidity as examples. Where a study uses multi-dose vials, the template wants additional information on stability and on the expiration time after initial use, for example once the seal is broken.